**Is the isComplete() check skippable?**

*Question:* I've used `MessageAccumulator` from the Anthropic PHP SDK for a while and go straight to `message()` after the loop. If the loop exited, Claude's reply is all there, surely?

*Answer:* A finished loop and a finished reply are different things, since a stream can end early. `MessageAccumulator`, which builds the final message out of stream events, reports this through `isComplete()`: it returns false when the stream ended early. Put the check between the loop and `message()`:

```php
use Anthropic\Lib\Streaming\MessageAccumulator;

$accumulator = MessageAccumulator::forMessages();
foreach ($stream as $event) {
    $accumulator->accumulate($event);
}
if (!$accumulator->isComplete()) {
    throw new RuntimeException('The stream ended early');
}
$message = $accumulator->message();
```

With the exception in place, your code reaches `message()` only for a stream from `createStream` that ran to completion.